**Which skill in the GitBook plugin for Claude deals with API reference pages? My OpenAPI block is misbehaving.**

Use `write-openapi`. It is the skill for OpenAPI/Swagger API reference documentation in GitBook, and it covers authoring, configuring, structuring and troubleshooting that documentation. A misbehaving block falls under troubleshooting. The skill is intended for any task that involves a GitBook OpenAPI block, including the block written with this tag:

```
{% openapi %}
```

General markdown pages have their own skill in the same plugin, `write-docs`, while `write-openapi` is the one aimed at API reference material.